**The permission prompt countdown in Code Mode**

The countdown is a timer that a permission prompt can show in Claude Code's experimental Code Mode, in which Claude writes JavaScript to make tool calls. It can appear when no IDE is connected, and it looks like this:

```text
Claude Code will automatically block this request in 1:59, to avoid holding up an unattended session
```

Answer before the time runs out. If you don't, Claude Code refuses that call, and it refuses later calls that would show a countdown without prompting you. Sending Claude a message brings the prompts back.